**Q: One of my Claude Code subagents came back with its result marked as partial. What does that mean, and is the work lost?**

A subagent that stops at its `maxTurns` limit, the cap on how many turns it may take, returns this kind of result. Claude Code 2.1.246 (August 25, 2026) improved subagent results so that output from such a subagent is marked as partial. Earlier, the same output appeared finished even though the subagent had only reached its limit.

The output produced so far is still returned. It comes with a hint to continue the subagent through `SendMessage`, the tool for messaging an agent. Treat the partial output as unfinished, and have the subagent continued via `SendMessage` if you need the rest.